**Q: I'm working through the Research Desk workshop and some files are just stubs. Are finished versions available anywhere?**

Yes. The Research Desk workshop, in Anthropic's GitHub repository anthropics/cwc-workshops, includes a `research-desk/solutions` folder. The workshop is build-it-yourself: it leaves parts of the app unfinished as numbered stubs marked `TODO(workshop-N)`, and the solutions folder holds the finished versions of those files. Each one is stored at the same path it has in the app, so the completed counterpart of the app's `src/lib/orchestrator.ts` is found at `src/lib/orchestrator.ts` inside the solutions folder. The Research Desk itself is a hands-on Claude Managed Agents workshop in which you build an equity research desk that reads SEC filings.